Priya writes C++ for a company that builds desktop training software, and her manager wants on-screen text of what is said during Zoom meetings held in their Windows app. She wants a worked example before she reads the interface headers.

The Zoom plugin has one. It is a partner-built Claude plugin in Anthropic's knowledge-work-plugins GitHub repository, meant for planning, building and debugging Zoom integrations. Among its skill files is a Windows Meeting SDK example guide titled "Closed Captions and Live Transcription", found inside the plugin at this path:

```
skills/meeting-sdk/windows/examples/captions-transcription.md
```

The plugin itself lives under `partner-built/zoom-plugin/`. The guide shows in C++ how to implement both features, beginning with an overview, the controller architecture, the required headers and a caption event listener class. Priya can follow those parts in order as she adds the feature.